**The Knock plugin for Claude**

Knock is a plugin listed in the Claude plugin marketplace on claude.com. Its listing describes it as "Skills and MCP tools for building notifications with Knock." The plugin has two kinds of component. One is an MCP connection, also named Knock, that connects to mcp.knock.app. The other is a set of seven skills, each covering a specific part of notification work, such as setup, migration, in-app UI and messaging strategy. The listing page offers an "Add to Claude" button.